**Prompt review: variance slides in Claude Cowork**

A colleague submitted this Claude Cowork prompt for review:

```
Make some slides for the board from the March variance workbook.
Use our usual look.
```

**Comment 1: name each part of the output.** The CFO expects headline, drivers and outlook. Stating all three avoids a fourth slide of filler.

**Comment 2: answer leadership's first question.** Executives ask first about non-recurring items. Have Cowork separate those known one-timers on the drivers page.

**Comment 3: point to the deck itself.** "Our usual look" gives Cowork no example. Asking it to match last quarter's deck layout makes the actual file the example instead of a description of the template.

**Comment 4: keep the materiality number in the project.** Materiality is the cutoff for which variances get reported. With that value in the Cowork project instructions, "our materiality threshold" means the team's figure each month. A project created from the board-prep folder also keeps the slide template and the CFO's preferred phrasing attached.

Revised prompt:

```
Build the three exec slides from the March variance workbook: a headline page with result vs plan, a drivers page with top movers above our materiality threshold and the known one-timers called out, and an outlook page with what carries into Q2. Match last quarter's deck layout and write the .pptx to the close folder.
```

**Suggested additions.** Specify the chart type with "Use a waterfall on the drivers page." Ask for speaker notes with "put the supporting detail in the notes pane, not on the slide," which leaves the page clean and the backup one click away.